**Q: I've been treating extended thinking and research in Claude as either/or. Is there any point in using both at once?**

They can be combined, and each contributes something different. Extended thinking is Claude's capability for complex reasoning, and research is its capability for gathering information from multiple sources across the web and your integrations. Used together, they allow Claude to plan its approach thoughtfully and also execute comprehensive information gathering.

The pairing fits jobs that need both, such as researching emerging technologies for a business proposal or analyzing multiple scientific papers for a research project. If you want no web searching or integrations and just want Claude to think harder, extended thinking on its own is the best choice.